# How to Triage a Blank Zoom App Panel in 60 Seconds

A Zoom App that opens as an empty panel, or refuses to load, has a short list of usual causes. The Zoom Apps SDK 5-Minute Preflight Runbook, part of the partner-built Zoom plugin in anthropics/knowledge-work-plugins, points a blank panel at three suspects: the domain allowlist, HTTPS and CSP (Content Security Policy) headers. Of these, the domain allowlist is the first check, and it must hold the exact dev and prod domains that the app uses.

The runbook's 60-second triage has five confirmations:

1. **Open the app URL in a browser.** It should be HTTPS and reachable directly.
2. **Compare the host with the Marketplace allowlist.** The exact host has to be allowlisted in Zoom Marketplace, and subdomain differences count.
3. **Look for a redirect loop.** Repeated 30x responses in the network tab are the sign of one.
4. **Check the headers.** CSP and X-Frame-Options must not block use in Zoom's embedded browser.
5. **Match the tunnel.** The local tunnel URL in the app config must be the same as the tunnel that is currently active.

The fifth step connects to the runbook's advice on local development. There it recommends a stable HTTPS tunnel, with ngrok or an equivalent tool as the example, and says to update the Marketplace config when the tunnel URL changes. If the tunnel has a new URL and the configuration still holds the old one, step five fails until the two are brought back into agreement.